**Credentials for `inference_data_privacy`**

`inference_data_privacy`, the Update Workspace parameter in the Claude API's beta organization API that controls a Workspace's retained inference data, transcript copies and human review, is set with an OAuth token or with an API key that belongs to a user or a service account. An Admin API key has one narrow use here: it can set `safeguards_storage` to `none`, and only when the organization is on zero data retention and the change doesn't detach storage. The parameter also requires the `anthropic-beta` value `efs-2026-10-01`.